**Portability notes: taking a Python Agent Skill from claude.ai to the Claude API**

Package access differs by platform, which matters for any Agent Skill that bundles scripts. Skills run in a code execution environment. On claude.ai that environment can install packages from npm and PyPI and pull from GitHub repositories. On the Claude API it has no network access and no runtime package installation.

**State the dependency.** An instruction such as "Use the pdf library to process the file" assumes that something is installed and does not say what. The better pattern in `SKILL.md`, the Skill's main file, names the package and shows its use:

````markdown
Install required package: `pip install pypdf`

Then use it:
```python
from pypdf import PdfReader
reader = PdfReader("file.pdf")
```
````

**Confirm that it exists.** Writing the package down completes half the job. The author also verifies that each required package is available, using the code execution tool's documentation. This step carries particular weight for the Claude API, since a missing package cannot be fetched at runtime there.

**Fix the paths.** A script written on a Windows machine may carry backslashes. Windows-style paths have no place in a Skill, so `scripts\fill_form.py` becomes `scripts/fill_form.py`, and every other path uses forward slashes as well.

**Explain the numbers.** "Voodoo constants" are values with no justification, such as a page limit of 37 that nobody can account for. Every value in a Skill's code should be justified.

**Let the scripts do the work.** A bundled script should solve the problem it meets and should not hand that problem back to Claude. Its error handling should be explicit and helpful, for example by reporting which file or field was missing. Each script also needs clear documentation.